The file you originally deployed is the one to consult when restoring certain IAM roles for a customer-owned Amazon S3 bucket in the Enterprise Frontier Safeguards (EFS) beta. Switching to another setup file isn't part of the repair; the goal is to put the earlier arrangement back unchanged. You can recognize the setups this applies to by their role names, which are fixed, as in `anthropic-efs-ingest`.